**ActiveCampaign connector: list tools**

The ActiveCampaign connector for Claude includes six tools for lists among those named on its Claude marketplace page:

```
list_lists
get_list
get_contact_list_memberships
create_list
update_list
add_contact_to_list
```

Two of them, `get_contact_list_memberships` and `add_contact_to_list`, mention both contacts and lists in their names. The remaining four refer to lists alone. Organizing contacts is one of the uses that the connector's listing describes.